**Worked example: a team sets up a software factory in Warp**

This hypothetical case follows an engineering team through the capabilities that Warp's Claude Marketplace listing describes. Warp calls itself an open platform for building and running cloud software factories, which are orchestrated groups of specialized agents that automate engineering workflows.

*Step one: lay out the work.* The team wants incoming issues handled from start to finish. Warp's listing covers that span, from issue triage and implementation to code review and verification, so the team orchestrates specialized agents across those stages.

*Step two: define the factory.* The team writes its factory as code and connects the tools and environments it already works with. Because Warp accepts any model or agent harness (the software that runs a model as an agent), the team still has to choose which ones to use.

*Step three: compare candidates.* To make that choice, the team tests agents on tasks drawn from its own work. Warp lets it compare models against models and harnesses against harnesses, measuring cost, quality and performance.

*Step four: keep refining.* Once the factory is running, the team turns to Warp's built-in scorers, observability and self-improvement agents. The purpose Warp gives for these three is to improve the factory with every run.